**Calling Claude Managed Agents over raw HTTP. Which endpoints create a vault, list them, and fetch one?**

Three endpoints handle those jobs for vaults, the stores of credentials that Anthropic manages on your behalf:

| Method | Path | Operation | Purpose |
| --- | --- | --- | --- |
| `POST` | `/v1/vaults` | CreateVault | Creates a vault |
| `GET` | `/v1/vaults` | ListVaults | Lists vaults |
| `GET` | `/v1/vaults/{vault_id}` | GetVault | Returns a vault's details |

Managed Agents is in beta, so raw requests need `anthropic-beta: managed-agents-2026-04-01`. They also need an `anthropic-version` header (for example `2026-10-21`) and an API key, sent in `x-api-key` or as `Authorization: Bearer <key>`. In the Python and TypeScript SDKs, the matching methods are `client.beta.vaults.create`, `list` and `retrieve`, and the SDK sets the beta header for you.